# Side by Side: A Research Assistant Run Live and Run as a Message Batch

One research prompt can reach Claude in two ways. A synchronous Messages request is processed on its own with an immediate response. The Message Batches API takes many Messages requests together and processes them asynchronously. The comparison below shows what carries over when a market-research tool moves from the first to the second.

| Question | Answer for a Message Batch |
| --- | --- |
| What does it cost? | 50 percent less, with higher throughput |
| How long is the wait? | Under 1 hour for most batches |
| How does output arrive? | As a single file, so `stream: true` is a validation error |
| Can Fast mode shorten the wait? | No; `speed` tunes synchronous latency and is rejected |
| Do server tools work? | Yes, all of them |
| Do Async tools work? | No, they aren't available in batch requests |
| What happens on a refusal? | The request is retried; `fallbacks` returns a validation error |

The server tools that a batched request can use are web search, web fetch, code execution, MCP connectors, advisor and tool search. Vision, system messages, multi-turn conversations and extended thinking are accepted too, so a batched request can read a chart image, search the web and run code.

For the research tool, the split follows from who is waiting. An analyst typing a question needs an immediate response and stays on synchronous calls. The weekly sweep over thousands of companies can wait, so it belongs in a batch, with its own logic for retrying refused requests because Server-side fallback doesn't apply there.